**What's Buzz, from Block?**

Buzz is an open-source collaboration workspace that Block built for teams made up of both people and AI agents. Inside it, humans and agents work side by side in shared channels and threads. Block uses it for its large code migrations, in which Claude Fable 5 acts as orchestrator and directs smaller models such as Opus or Sonnet. Bradley Axen, Block's Head of AI Capabilities, told Anthropic in an interview dated October 8, 2026, that Block runs that whole setup on Buzz. In his words, "It gives us great visibility into how the team is progressing." Buzz is one of the end-to-end AI products that Axen's team builds.